A hedge fund researcher is starting work on a listed company. He has one uploaded presentation, knows that public filings exist, and worries about learning late that the numbers are patchy.

Step 1.1 of the datapack-builder skill, "Analyze source data", covers this opening stage. The skill is part of the Investment Banking plugin in Anthropic's financial-services GitHub repository and builds Excel workbooks for investment committees. It tells Claude to access source materials in the form of uploaded documents, web search for public filings, or data from an MCP server (a connected data provider using the Model Context Protocol). Claude is then to review the data structure, identify key sections and locate the financial statements, typically 3-5 years historical. Management projections are identified if included, and the fiscal year end date is noted. Any data quality issues are to be flagged immediately, in this first step.